**Keeping per-step summaries when an agent leaves Claude Sonnet 5.5**

To keep showing a summary for each progress update, meaning the longer text between tool calls, a Messages API agent moved to Claude Opus 5.6 sets the thinking type to `"adaptive"` and `display` to `"summarized"` or to the beta value `"updates"` (sent with the `thinking-display-updates-2026-08-18` header). The Claude Sonnet 5.5 route to those summaries is closed, because Claude Opus 5.6 answers it with a 400 error. That route was a thinking type that also turned off up-front thinking, named `between_tools`:

```json
{ "type": "between_tools" }
```